# Timeline: What Follows "Send This" in the Common Room Plugin

The compose-outreach skill belongs to the partner-built Common Room plugin in Anthropic's knowledge-work-plugins GitHub repository. It generates personalized messages from Common Room signals and handles enrollment in a sequence when the seller wants to send. Drafting phrases such as "write an email to [name]" trigger it, and so do "send this", "add them to a sequence" and "enroll [person] in [sequence]". This timeline covers the main tool calls the skill assigns to Claude after such a request for a saved contact. Requests with more than 10 contacts, or with a filter instead of names, go to the contact-actions skill.

**First, the destination.** Claude calls commonroom_list_action_destinations with the action enroll_in_sequence and recommends the sequence whose name or steps suit the hook, the signal that the outreach is built on. It says why, and asks which mailbox to send from when the provider requires one; with Zoom Engage the default sender is the seller. A disabled Sequences category ends the process here, with a note that a workspace admin can allow it.

**Next, the approval.** The seller approves once, and that approval spans the contacts, the sequence, the sender and the final message snippets.

**Then, the enrollment.** Claude passes contactIds and the edited messages to commonroom_enroll_in_sequence and tells the seller that this sends real outreach on the sequence's schedule.

**Last, the check.** Using the runId, Claude reads commonroom_list_action_logs and reports every contact as succeeded, failed (with the reason) or pending. Failures are not retried automatically, since repeating the call starts a new run and can enroll contacts twice. Claude offers to rerun only the failed contacts and waits for the seller's agreement.